While working in Claude Code, a developer at a weather-alert service built and refined a set of instructions for wording storm notices. It works in her coding sessions, yet the backend that calls the Claude API cannot use it, and the editors on claude.ai do not see it either.

Nothing is broken. She created a custom Agent Skill, a directory containing `SKILL.md` and any bundled files, and custom Skills do not sync across surfaces. One added in Claude Code or on claude.ai is absent from the API, and one uploaded to the API is absent from claude.ai and Claude Code.

Every surface requires its own upload and its own management. For the backend, she uploads the Skill through the Skills API, which makes it available to all workspace members. The editors need a separate upload on claude.ai, and later revisions must be applied on each surface.